**`allow_package_managers` in Claude Managed Agents**

`allow_package_managers` is an option for `limited` networking in a Claude Managed Agents environment, the config that defines an agent's sandbox. Under `limited` networking, the environment allows only what the job needs, and this option covers package installation. Turn it on if the agent installs packages as part of its work:

```yaml
allow_package_managers: true
```

A job that installs nothing has no need for the option.